The database swap is the step in a self-hosted Claude Managed Agents restore where the PostgreSQL database loaded from a backup takes over the name of the current database. Because the name stays the same, existing connection settings keep working. The database being replaced is not deleted: it remains on disk with `_upgraded` added to its name, so `<database>` becomes `<database>_upgraded` and `<database>_restored` becomes `<database>`.